**`ANTHROPIC_ENVIRONMENT_KEY` during a key replacement**

`ANTHROPIC_ENVIRONMENT_KEY` is the variable that carries the environment key for a process that polls a self-hosted Claude Managed Agents server. To move your own workers to a new key, set this variable to the new value for each polling process and restart that process. Revoke the old key only after no worker uses it. A worker that still presents a revoked key gets a `401` error and gives up the session that it was serving.